A smart-home installer's deployment script resends the configuration of its troubleshooting assistant every hour, whether or not anyone touched it. Worried about piling up thousands of identical revisions, the developer starts writing code that compares old and new settings before each send.

For an agent in Claude Managed Agents, that comparison is not needed to keep the history short. An agent's version is a sequential integer that increments only when `POST /v1/agents/{id}` actually changes something. An update that changes nothing creates no new version and returns the current one, so an agent at version 12 is still at 12 after a day of identical sends.

One condition matters if the script includes the optional `version` field in the update: a value that doesn't match the agent's current version returns a 409, even when the fields sent equal the stored values.